**Q: If Claude Tag changes something in one of our connected tools, how do I trace it afterwards? Does it show up as one of us?**

It shows up as Claude. With Claude Tag, Claude acts under its own account in your team's connected tools, which makes every action attributable. To find out what Claude did and when, look at the tool's own log. This holds for tools connected to a single private channel as well: if a billing system is connected to a private finance channel, the billing system's log shows Claude's actions under Claude's account. That account also sets the limits, since Claude can do only what the account is allowed to do.